The upgrade checklist for the Flutter Video SDK, found on the Version Drift page of the partner-built Zoom plugin for Claude, devotes its third step to re-testing the lifecycle. The lifecycle has five stages, written in this order:

```
init -> join -> media -> leave -> cleanup
```

The re-test therefore starts at init, continues through join, media and leave, and finishes at cleanup.